The opening lines of the recommended Claude Opus 4.8 code-review prompt switch off filtering while the model is finding bugs:

```text
Report every issue you find, including ones you are uncertain about or consider low-severity. Do not filter for importance or confidence at this stage - a separate verification step will do that.
```

They ask for uncertain and low-severity issues along with everything else, and they assign filtering to a later verification step. The prompt can be used even when the harness has no actual second step.